Rafael, a site reliability engineer, has just split his workshop agent into a lead and several helpers. Tool requests now arrive with an extra field, and he wonders whether the helpers need separate handling and where the tools actually run.

The notes for Claude Code in "Ship Your First Managed Agent", the Claude Managed Agents workshop in anthropics/cwc-workshops, answer both questions. The workshop's custom tools run on the local machine, in the function `handle_tool()`.

Part 2 adds multiagent, with an incident commander and an investigator for each alert page. When one of these sub-agents calls a custom tool, the call arrives on the session stream with `session_thread_id` set. That is the field Rafael noticed. The workshop's CLAUDE.md says to "answer it like any other", so a sub-agent's call gets a reply in the same way as any custom tool call.